**Q: Auto-compact is off on both my machine and my colleague's. My Claude Code context-limit line says "auto-compact is off · /config to turn it on" and hers doesn't. Why the difference?**

Claude Code shows that hint only when changing `/config` would actually take effect. The **Auto-compact** toggle in `/config` writes `autoCompactEnabled` to your user settings, and when it is off there you see:

```text
Context limit reached · /compact or /clear to continue · auto-compact is off · /config to turn it on
```

Her line omits the hint if, for example, `DISABLE_AUTO_COMPACT` or `DISABLE_COMPACT` turned auto-compact off, or if a higher-precedence scope such as project or managed settings set `autoCompactEnabled` to `false`. Check her version too: before v2.1.235, the line never carried an auto-compact hint.